**Q: When a researcher sends a job from the Claude Science desktop app to Modal or an SSH host, whose encryption key applies?**

Neither your organization's customer-managed encryption key (CMEK) nor any Anthropic-managed key applies. Work that members send to their own SSH hosts, Modal account, or scientific model endpoints goes directly to those destinations without passing through Anthropic. You therefore need to review how those providers handle data.

An organization can turn these connections off under **Organization settings** > **Claude Science**. CMEK covers the content Anthropic stores from the app, such as model-call logs of conversations and published skills.

Access to the standalone app ended on December 16, 2026 (January 8, 2027 for Enterprise).